**`not_found_error` from Claude Mythos: two possible causes**

`not_found_error`, sent with status 404, has two readings when a Claude API request names Claude Mythos 5, 5.1 or 5.2. Either the data retention configuration doesn't meet the model's requirement (30-day retention, unless the organization qualifies for zero data retention), or the caller has no access to the model. The other models with this requirement, known together as Covered Models, report a retention shortfall as a 400 `invalid_request_error`. Ask the account team to confirm access first, and turn on retention only afterward.